Jess Yan, product manager for Claude Managed Agents, splits her workflow across Anthropic's products. She uses Claude and Claude Cowork for open-ended research and discovery, the murky, early-stage exploration where she wants an ongoing conversation. Once she has greater clarity on the job to be done, she uses Claude Code to write and ship a custom agent for it, built on Managed Agents. She describes this split in her article "Product development in the agentic era."